With an API key as its authentication, a Claude Code session gives Claude no way to find your cloud sessions or your sessions on other computers. The same limit applies on Amazon Bedrock, Claude Platform on AWS, Google Cloud's Agent Platform and Microsoft Foundry. Discovering those remote targets for cross-session messaging takes a session whose active authentication is a claude.ai sign-in, that meets the remaining requirements of Remote Control, and that is connected to Remote Control.